On each item returned by the `anthropic_beta_skills` data source in the Anthropic Terraform provider (public beta), `source` is a nested object with a `type` string. That string has four possible values. `"custom"` means authored by the platform user and private to their workspace. `"anthropic"` means published by Anthropic, shared and read-only. `"anthropic_example"` marks an Anthropic-published sample Skill, and `"plugin"` marks a Skill resolved from an installed plugin.

```hcl
data "anthropic_beta_skills" "all" {}

output "origins" {
  value = [for s in data.anthropic_beta_skills.all.items : s.source.type]
}
```